How many failed deliveries does it take to lose a Claude Managed Agents webhook endpoint? No count applies. What matters is how long the endpoint has gone on failing without a break, and that clock starts over whenever the endpoint returns one `2xx`. A handler that errors on one event but succeeds on others therefore stays enabled. When failure is unbroken for a sustained period, `disabled_reason` becomes `auto-disabled after sustained delivery failures`; the Console can re-enable the endpoint, but events from the disabled period are not resent.